Up to 2 business days can pass between an access and the appearance of its Access Transparency event on the Compliance API Activity Feed, and no other endpoint in this design gives an earlier look: the signed, append-only record of these events accepts one only when it is eligible to be served. At that point the record is written first and the feed follows, which can leave a short window with an entry but no feed event. That window is expected behavior of the transparency log (beta), not a mismatch.